**Which products may start sessions in an environment**

An empty `current_products` array in the Claude Compliance API feed means that every product may start new sessions in the environment, while a populated one lists the permitted names, for example `claude_tag`. No earlier list is kept for comparison, and the field is optional. The entry does not prove that the change took effect, because it also covers a failed change whose outcome is not known. It is the `Products` object, `type` `products`, in the `updates` array of an `environment_updated` activity.